Claude Fable 5 was introduced in the Claude Code changelog under version 2.1.170. Anthropic described it as "a Mythos-class model that we've made safe for general use" and said that "Fable's capabilities exceed those of any model we've ever made generally available." Claude Code users were told to update to version 2.1.170 to get access, and the entry linked to Anthropic's announcement at https://www.anthropic.com/news/claude-fable-5-mythos-5.